**When do I actually have to send the container ID back to the Claude API, and when is it my choice?**

It depends on whether Claude's code is paused. In programmatic tool calling, Claude's script runs in a code execution container and stops when it calls one of your tools. While such a call is waiting for your result, the container ID is mandatory on the request that delivers it, and the API rejects the request if the ID is missing. At other times it's optional: pass the ID to reuse the container and keep its state, or omit it and get a new container.

In the Python SDK, where `messages` holds the full history plus your `tool_result` and `tools` is the original array:

```python
response = client.messages.create(
    model="claude-opus-5-6",
    max_tokens=4096,
    container="container_xyz789",
    messages=messages,
    tools=tools,
)
```